**`headersHelper` in Claude Code**

`headersHelper` is a setting on a Model Context Protocol (MCP) server's config that names a command for generating headers at connection time. Claude Code runs the command when connecting and merges its output into the headers it sends. A dynamic header overrides a static entry in `headers` that has the same name. The setting suits authentication such as Kerberos, short-lived tokens, or internal SSO. Its value can be an inline command or, as here, a script:

```json
{
  "mcpServers": {
    "internal-api": {
      "type": "http",
      "url": "https://mcp.internal.example.com",
      "headersHelper": "/opt/bin/get-mcp-auth-headers.sh"
    }
  }
}
```